**Pre-launch checklist: input spending for a museum audio guide assistant (Claude API, TypeScript)**

The assistant answers visitor questions with `claude-opus-5-6`, using the exhibition catalogue as its `system` prompt. Work through these items before opening day.

**1. Does the estimate describe the real request?** `client.messages.countTokens` counts the input tokens of a planned request, and its arguments mirror that request: the same `model` ID, the same `messages` array and the same `system` prompt. Leaving the catalogue out of `system` would count a different request. Confirm that the call has `await` in front of it, as `client.messages.create` does.

**2. Is the dollar figure logged?** The full pattern is short:

```typescript
const countResponse = await client.messages.countTokens({
  model: "claude-opus-5-6",
  messages: messages,
  system: system,
});

const estimatedInputCost = countResponse.input_tokens * 0.000004;
console.log(`Estimated input cost: $${estimatedInputCost.toFixed(4)}`);
```

Label the number in your dashboard as an estimate of input cost in dollars. It says nothing about the answers generated.

**3. Is the context shared across requests?** A catalogue of around 50KB sent with one brief visitor question after another is the case for prompt caching, which reduces the price of repeated context. Add `cache_control: { type: "ephemeral" }` at the top level of the `client.messages.create` call.

**4. Is the projected saving scoped correctly?** On repeat requests the discount touches only the cached portion, so apply it to that part of the input and leave the rest at its normal price. Treat 90% as an approximation. Cache reads are priced differently from one model to another, so redo the projection if the assistant moves off `claude-opus-5-6`.